`ant auth login` signs a developer in to the `ant` CLI for the Claude API, but the login it creates does not always win. An environment variable can take precedence over it. The CLI makes the situation visible: `ant auth status` prints a warning whenever an environment variable is overriding the login, in addition to showing the organization and workspace that are logged in.

```bash
ant auth status
```